Five questions are answered for every major product in an equity research initiation report: what it does, who uses it, how it is priced (with typical contract values), how it compares to alternatives, and what customers, revenue and growth it shows. The matching fields are Description, Target Customers, Pricing Model, Competitive Positioning and Traction. Together with a technology overview and a roadmap of products in development, they form Core Technology/Products in the initiating-coverage skill's report template, published in Anthropic's anthropics/financial-services repository.